**I can't find a Refresh button for one of my linked accounts in Anthropic's Verification Portal. Where should it be?**

Open the portal's **Linked accounts** page, open the account, and click **Refresh**. A refresh verifies the account again and links its new Claude Platform organization to yours, a link that you can't undo yourself.

Not every linked cloud account has the button. It appears only for an AWS account or a Google Cloud project that was linked with the setup steps in "Link a cloud account." That means an Azure subscription won't show it, and neither will an account that was linked some other way. If the button is missing, check the type of account and how it was linked.